**Q: My understanding is that the prior-auth-review-skill in anthropics/healthcare pauses after the assessment instead of rolling straight into the decision. Is that right?**

Yes. Subskill 1, Intake & Assessment, writes its consolidated output to `waypoints/assessment.json`, and the skill estimates this stage takes 3-4 minutes. Claude then stops and asks the user:

```
Ready to proceed to Subskill 2? (Y/N): ___
```

A Y moves the prior authorization review on to Subskill 2, Decision & Notification. An N makes Claude save and exit, so the decision stage does not start until the user agrees to it.